Cloud sandboxes in Claude Managed Agents (beta) include a set of command-line utilities. The system tools are `git`, `curl`, `wget`, `jq`, `yq`, `tar`, `zip`, `unzip`, and `tmux`. The development tools are `make`, `cmake`, and `ripgrep` (run as `rg`), plus `docker`, which has limited availability. For text there are `sed`, `awk`, `grep`, `vim`, `nano`, `diff`, and `patch`.